While wrapping HTTP calls in a shared client for her university's IT team, Amara reaches the call that changes a Slack channel's Claude Tag settings. She needs to know which version and beta headers the wrapper should be able to send.

The call is Update Slack Channel, a beta endpoint of the Claude API at `POST /v1/organizations/claude_tag/slack_channels/{id}`. It accepts two optional headers. `anthropic-version` is a string, and `anthropic-beta` is an array of `AnthropicBeta` values. The reference curl call for the endpoint sends these values:

```
anthropic-version: 2026-10-21
anthropic-beta: experimental-claude-tag-2026-10-21
```

The date `2026-10-21` appears in both, once as the version and once at the end of the beta name. Amara's wrapper can follow the same call for its other headers, which are `Content-Type: application/json` and `Authorization: Bearer` followed by the API key.